Homeowners planning a renovation come back to the same chat for months, discussing tiles, wiring and budgets. When a thread gets too long, the app shows a banner asking them to open a fresh chat and retype the important decisions, which users dislike.

Server-side compaction on the Claude API addresses this. It automatically summarizes the earlier parts of the conversation on the server, which lets the conversation carry on beyond the context window limit, the cap on how much history and new output the model can hold at once. The developer does not have to write summarizing logic, and the homeowner stays in one thread.

Compaction is a beta feature, available for Claude 4.6 and later models and for Claude Mythos Preview, so the renovation app has to run on one of those.